**Q: How is the final close packet from Anthropic's close-month skill organized?**

The close-month skill in the small-business plugin gives Claude the instruction "Merge, do not staple," so the close and the forecast are combined into one packet that reads in a set order:

1. What the month was
2. What the books say
3. What the next 90 days look like off those books
4. What is still open

The skill's example, for Okonkwo Mechanical, shows the merged style: "April closed at USD 84,200, up 6% on March. Margin held at 38%. Two receipts outstanding. The 30-day forecast is USD 11,400 net at the midpoint — Rosewood's USD 12,400 is the swing."